"what should we list the Loridans house at?" is a pricing question, and in TurboOffice it is answered by looking at the sales around the home. That way of pricing a property is called a CMA. For users who work their real estate deals from Claude through the Turbooffice plugin, the skill that carries it out is named cma.